Six weeks ago, a board game database had Claude write rule summaries for its whole catalog through the Message Batches API, which processes Messages requests asynchronously. The developer treated the batch as permanent storage and never saved the output. Now the batch is still visible, yet its results will not download.

Batch results are available for 29 days after the batch is created. Past that point the batch itself can still be viewed, but its results are no longer available for download. The count begins at creation, so the time spent processing comes out of the 29 days.

For future runs, the pipeline should poll the batch's status, retrieve the results once processing has ended, and write them to the database's own storage well inside the 29-day window.